Correlation exploration in the `/explore-data` skill, part of the data analyst plugin in Anthropic's knowledge-work-plugins repository, deals with relationships between numeric columns. Claude is instructed to compute a correlation matrix covering all metric pairs, flag strong correlations (|r| > 0.7) for investigation, and check for non-linear relationships, for example quadratic or logarithmic ones. The skill also tells Claude to say explicitly that correlation does not imply causation.